# Worked example: preparing ad designs for a client

Suppose a designer is asked to prepare ad designs in Canva for a client and has added Canva Design Skills - Automations.app, a plugin from Automations.app in the Claude marketplace. The plugin's skills are independent named workflows, so the order below is the designer's own choice.

1. **Settling the job.** Nothing has been built yet, so the designer starts with `canva-design-brief`. That skill exists to clarify the audience, objective and deliverables before a Canva design is built.

2. **Learning the brand.** The client has a Canva Brand Kit. Using `canva-brand-kit-review`, the designer has it reviewed, with the approved logos, color roles, typography and reusable assets mapped.

3. **Producing the ads.** Next comes `canva-ad-creative`, which designs testable Canva ad concepts along with placement-specific versions, meaning versions suited to each spot where an ad would appear. The skill does this without launching ads, so at the end of this step the designer has designs and no ad has been launched.

4. **Checking origins.** Some elements in the ads came from Canva and others were supplied by the client. Before the handoff, the designer turns to `canva-asset-rights-check`. It tracks the provenance, or origin, of Canva assets and supplied assets ahead of a client or commercial handoff.

In this example, two skills are tied to a point in time: `canva-design-brief` belongs before building, and `canva-asset-rights-check` belongs before handoff.